The zoom-video-sdk-flutter skill, which belongs to the partner-built Zoom plugin in anthropics/knowledge-work-plugins, opens its Core Notes with a distinction between two kinds of Zoom video. Its wording is: "Video SDK sessions are custom sessions, not Zoom Meetings." According to the skill, then, a Flutter app built on the Zoom Video SDK works with a custom session, which is a different thing from a Zoom Meeting.